A bicycle-parts retailer sends all of its Claude API calls through one shared helper function, written long ago, that attaches sampling settings to each request. When the team points its product-question assistant at Claude Sonnet 5, the calls come back as 400 errors even though the prompts are unchanged.

The helper is the cause. Claude Sonnet 5 returns a 400 error for a request that sets any of these sampling parameters:

```text
temperature
top_p
top_k
```

The constraint is new for Sonnet-class models, which explains why the same helper worked with the team's earlier Sonnet model. Deleting only `temperature` is not enough if `top_p` or `top_k` is still attached, so the migration removes all three. Where those settings were meant to shape tone or variety, system-prompt instructions now do that job.